To get an onboarding plan for a new team member from Anthropic's HR plugin, a user types a slash command followed by who is starting and in what position. The hint for that argument reads `<new hire name and role>`. In the `human-resources` plugin of the anthropics/knowledge-work-plugins repository on GitHub, the command that takes this argument runs the onboarding skill, and its documented form is:

```
/onboarding $ARGUMENTS
```